**Redeploy or restore: a decision guide for self-hosted Claude Managed Agents**

A rollback takes a self-hosted Claude Managed Agents deployment from the new release back to the old release, meaning the one that ran before the upgrade. It is the answer to an upgrade problem that you can't fix. When the upgrade itself failed, troubleshoot it before anything else, because you might still be able to finish it.

An upgrade migrates the database, and that migration can't be reversed. The choice of method therefore turns on one question: can the old release run on the migrated database?

| The old release... | Method | Result for your data |
| --- | --- | --- |
| accepts the migrated database | Redeploy the old release | Every record is kept |
| refuses the migrated database | Restore your backup | Everything written since the backup started is lost |

Two events settle the question for releases 0.18.0 and earlier. Those releases refuse the database after either one:

- An agent has started a dynamic workflow run. A failed run counts too.
- All of your servers have had the `skills.store` setting at the same time. Removing the setting later doesn't change the outcome.

If no dynamic workflow run has started yet, set `workflows.enabled` to `false` now to prevent the first one.

When you can't tell which row applies, attempt the redeploy. An old release that refuses the database doesn't modify it, so the restore remains available afterward. A redeploy of 0.16.x or earlier does carry a separate risk: sessions that the new release served can fail or end after the rollback, and they can lose their `/workspace` files.